"Nobody on my desk can see them." An Owner of a bank's Claude Enterprise organization gets this message from a trader who wants Claude's specialized tools for financial work. On Enterprise plans, Skills stay hidden from members until an Owner turns on two switches for the organization: code execution and Skills. Turning on only one leaves members unable to see Skills.

To find both switches, the Owner follows these steps:

1. Open Organization settings.
2. Search for "Skills".
3. Click the first result.
4. Turn on both code execution and Skills.

After that, members can manage their own skills. The six Claude for Financial Services Skills carry an additional condition: they are in research preview for Claude for Financial Services users who join the waitlist, and Enterprise customers should contact their account manager for priority access.